Playbook positions, review framework, house style and supervision model are examples of setup questions that each claude-for-legal plugin asks for itself. Facts about the company are treated differently: its name, industry, size, what it sells, jurisdictions and regulators, along with practice setting, risk appetite and escalation names, are kept in one place and not asked again once saved. That place is the shared company profile, `company-profile.md`, as described in the `product-legal` cold-start interview of Anthropic's anthropics/claude-for-legal repository.